A school district's budget tool shows Claude spend per campus, but the campus figures fall noticeably short of the district figure. The gap is far bigger than rounding.

The tool uses the Usage and Cost Analytics API's beta reports by project and project tag (header `analytics-usage-cost-2026-08-24`), with the total taken from the same request minus its group-by values. The developer should work through four checks in this order:

1. Confirm that rows with no project or no tag value were added in.
2. Compare `data_refreshed_at` on the report and on the total. Different timestamps mean the data was refreshed between the requests, so both must be sent again.
3. If the timestamps match, verify that every page of the report was read.
4. If every page was read, resend both requests, since results can change between pages.